**Task (Unified Claude)**

A task, in Unified Claude for Claude Desktop on third-party platforms (3P), is a conversation in the **Claude** tab where Claude has more tools than it has in a chat. Two examples of those extra abilities: Claude can create and change files in folders that the user attaches, and it can create scheduled tasks. Unified Claude is the feature that brings chats and tasks together in that one tab.